# Troubleshooting Guide: Matching a Rivet Problem to a Listed Risk

The rivet-sdk skill in the partner-built Zoom plugin (anthropics/knowledge-work-plugins repository) attaches two risks to each of its Rivet scenarios. This guide sorts the risks of four scenarios by the kind of application being debugged.

**If the application is a Team Chat standup bot:** failing endpoints point toward scopes that are misaligned. Absent callbacks point toward a wrong port in the Marketplace event subscription.

**If it is an ISV admin automation service:** recall how it works. An internal request to create or update Zoom resources reaches the backend, Rivet endpoints wrap the REST calls, and webhooks confirm the completion state. Check first whether `accountId` is missing or the S2S (server-to-server) credentials have gone stale. The second risk is that event schemas and API schemas can mismatch across versions.

**If it runs on AWS Lambda through `AwsLambdaReceiver`:** ask whether the design expects User OAuth from a receiver flow that is unsupported for it. Then verify that the secret token matches from one Lambda environment to the next, because a mismatch is the other named risk.

**If it is a multi-tenant event router:** tokens that vanish after a restart fit the risk of keeping them only in an in-memory store. The second risk is missing idempotency for retried webhook events. Idempotency is the property that handling the same event twice has the same effect as handling it once.